Restricting members to approved Claude Desktop extensions on a Team or Enterprise plan takes a finished list and then one switch. Each approved extension, the organization's own uploads included, is added with **Add desktop extensions** followed by **Add to your team**. Switching on **Limit the desktop extensions that your team can install on their desktop.** brings up the message **Allowlist enabled.** The work is done in **Organization settings > Connectors**, below the heading **Desktop extension allowlist** (**Claude Desktop** on some Enterprise plans), starting from **Allowed extensions**.